**Recognizing sub-task messages in Claude Code print mode**

A script that reads the messages Claude Code emits when run with the `-p` flag may need to tell which ones came from sub-tasks. Version 1.0.17, dated June 9, 2025, started including sub-task messages in that mode. To pick them out, check each message for the property named `parent_tool_use_id`.